**Q: C#, `Anthropic` package 13.0.0: `Role.User` doesn't resolve. Which namespace did it move to?**

It didn't move. Version 13 of the Claude API C# SDK (API version `2026-10-21`) removes the `Role` enums from both `Anthropic.Models.Messages` and `Anthropic.Models.Beta.Messages`. `MessageParam` and `BetaMessageParam`, which were classes in v12, are each a union of three role classes now. You express the role by choosing the class and dropping the `Role` assignment:

```csharp
// Before (v12)
Messages = [new() { Role = Role.User, Content = "Hello, Claude" }],

// After (v13)
Messages = [new UserMessageParam { Content = "Hello, Claude" }],
```

No cast is needed, since every role class converts implicitly to the union. The constructor form `new UserMessageParam("Hello, Claude")` is also valid.